Switching from Claude Sonnet 4.6 to Claude Sonnet 5.6 halves the fraction of base input price paid for tokens read from the prompt cache, from 10% to 5%. Claude Sonnet 5.5, Claude Opus 5.5 and Claude Opus 5.6 share that 5% level. A lower 2.5% level covers Claude Fable 5.1, Claude Fable 5.2, Claude Mythos 5.1 and Claude Mythos 5.2. The charge that varies this way by model is the prompt caching read price.